The GL Reconciler orchestrator, in the managed-agent template from Anthropic's anthropics/financial-services repository, can feed verified breaks into the Month-End Closer agent. It does so by emitting a `handoff_request` for `month-end-closer` in its final output. The script `scripts/orchestrate.py`, or the deployer's own Temporal or Airflow worker, then routes that request as a new steering event. The allowlist and payload-validation pattern for the handoff can be seen in `scripts/orchestrate.py`.